**Which notification types reach an SDK session?**

*Apart from permission prompts, does anything else trigger the `Notification` hook in the Claude Agent SDK?*

Three more types do. In SDK sessions, Claude Code runs the `Notification` hook, the callback that receives the agent's system notifications, for:

* `elicitation_complete` and `elicitation_response`, which belong to user-prompt elicitation flows
* `plugin_notification`, which is sent when a mod calls `$.ui.notify`

These come in addition to `permission_prompt`, which fires once a permission request has waited about six seconds on your `canUseTool` callback and needs TypeScript Agent SDK v0.3.233 or later, or Python Agent SDK v0.2.139 or later. The other types, such as `idle_prompt`, come from interactive UI that SDK sessions don't run.